Managing boards and their filters from a Claude conversation relies on two groups of tools. For filters, Claude has `create_board_filter`, `get_board_filter` and `list_board_filters`. For the boards themselves, it has `create_board`, `duplicate_board`, `update_board`, `get_board` and `list_boards`. Both groups, eight tools in total, come with the CorralData connector in the Claude marketplace, which connects Claude to the CorralData analytics platform.